# What can't be undone when Claude Design projects move to Claude

Moving a project from standalone Claude Design (claude.ai/design, closing December 14, 2026) creates an artifact in Claude. Several consequences of that move run in one direction only.

The first is the state of the original. Once a project has moved, its standalone copy is read-only for everyone, permanently. Most sharing follows the project, but chats and comments do not; they stay readable in the old copy until the site closes.

Deleting the new artifact is the second. Links to it stop working, and whatever lived only in the artifact disappears: changes, comments, and sharing set in Claude. A bulk move will not bring it back, because moving several projects at once, "Move everything" included, skips any project that moved before, even when its artifact is gone. When someone else owns the artifact, such as the Primary Owner after the project's owner has left, deletion means the project can't be moved again. The read-only standalone copy and its download are all that remain.

Deletion can also happen through inactivity. In an organization whose retention period covers artifacts, a moved project or design system can be permanently deleted when nobody opens it for that period. The clock starts on the move day, applies to items that have already moved, and resets with each open or edit.

The last one-way action belongs to Owners and the Primary Owner on Team and Enterprise plans. After "Move everything," they can run "Move what's left," open "Can't move in full yet," and click "Move without those files" for everyone's projects. The blocking files are left out for good, even in private projects, and project owners are not asked or notified. It is meant as the final step, after people have been told and have fixed their files.